**How far can one instruction file reach?**

It can reach any file in the sandbox, through a chain of up to five references. When a Claude Managed Agents (beta) agent in a cloud environment reads a file and a nearby `CLAUDE.md` or `AGENTS.md` loads, that file can cause more files to load as instructions. The target could be project documentation or a system file such as `/etc/hosts`. The mechanism is the `@` reference, an `@` sign followed by a path, written like `@docs/setup.md` or `@/etc/hosts`.